The owner of a print shop has one saved routine for reminding a customer about unpaid bills. Today it is one invoice and next month it will be another. He asks whether he needs a new script for each bill, and how the button in the chat knows which one he means.

One file is enough. Anthropic's Email Agent Demo separates action templates from action instances. A template is a TypeScript file in `agent/custom_scripts/actions/` that defines a reusable operation and the parameters that it accepts, such as an invoice number. During a conversation, the agent creates an action instance by providing specific parameters to that template. The instance appears as a clickable button in the chat. Today's invoice number yields one instance, next month's yields another from the same template, and each one runs when he clicks it.